A second-year chemistry student has a lab report due and can't work out what the marking criteria are asking for or where to begin. She wants to understand the task and still write the report herself. The Studytote plugin for Claude includes a skill called assignment-coach that fits this. As the plugin's listing describes it, assignment-coach helps a student understand an assignment or homework task, its rubric (the criteria it will be graded against) and how to plan it, and it does this without doing the work for them. It is meant for moments when a student asks about a specific piece of work, such as an assignment, an essay or a lab report. Her question names one particular report, which is the kind of request the skill is written for.